An elevator technician asks a troubleshooting app about a fault code, climbs into the machine room, and comes back to the tablet twenty minutes later. Sometimes the job resumes the next morning. The app's developer has Claude's API hold each chat on the server and needs to know how long that memory can be trusted.

The feature is message threads, in beta on the Claude Messages API, which lets later requests send only the new messages. Two time limits apply. Applications should expect a thread to expire 5 minutes after the last response that the API stored. Every thread is deleted by the API no more than 1 hour after it was last used.

A twenty-minute gap is already past the planning limit, and an overnight gap is past deletion. Since threads are best-effort, the app keeps the complete conversation and can send the full history in `messages`.